The author of a changelog-writing bot is drafting a script to confirm, whenever a pod comes up, that it can't talk to the cluster's control API. Self-hosted Claude Managed Agents on Kubernetes has startup checks that do this: a sandbox pod refuses to start if it can connect to an address that should be blocked. The cluster's API Service and cloud metadata services are tested in every `egress.mode`, including `publicInternet`, and `closed` and `gateway` modes test further addresses.

A sandbox that starts hasn't proved everything, though. The checks can miss cluster DNS access that a network policy grants to all pods, which lets sandbox code send data out in lookups. Run the DNS checks in your release archive's documentation when you install, and again whenever your policies change.